**Minimal Python example of a two-turn chat with the advisor tool?**

*I have one call working. How do I send a follow-up?*

Append the whole `response.content` as the assistant message, add the next user message, and repeat the call with identical settings. This Python SDK example uses Claude's advisor tool (beta) with `claude-sonnet-5` as the executor doing the work and `claude-opus-5-6` as the advisor it consults:

```python
client = anthropic.Anthropic()

tools = [{"type": "advisor_20260301", "name": "advisor", "model": "claude-opus-5-6"}]
messages = [
    {
        "role": "user",
        "content": "Build a concurrent worker pool in Go with graceful shutdown. Keep it brief.",
    }
]

response = client.beta.messages.create(
    model="claude-sonnet-5",
    max_tokens=16000,
    betas=["advisor-tool-2026-03-01"],
    tools=tools,
    messages=messages,
)

messages.append({"role": "assistant", "content": response.content})
messages.append({"role": "user", "content": "Now add a max-in-flight limit of 10."})

response = client.beta.messages.create(
    model="claude-sonnet-5",
    max_tokens=16000,
    betas=["advisor-tool-2026-03-01"],
    tools=tools,
    messages=messages,
)
```

Appending the full content rather than just the text preserves any `advisor_tool_result` blocks, which need to go back unchanged.